No thinking block was removed or shuffled, insists the developer of an interactive-fiction narrator on Claude Fable 5.1, yet the comparison of his captured requests flags a break right where the long story was summarized. Looking at the later request, he finds the summary and, still present, the messages that it summarized.

That is a known trigger. `prefix_diff.py`, the script that diffs consecutive Claude API requests for problems with preserved thinking (the API's check of replayed `thinking` blocks against their conversation), prints `CHAIN-BREAK` on its `!` chain line when summarized messages are left in the request instead of being removed. The same line also fires for a thinking block dropped mid-sequence or reordered, so it has more than one cause.

The line is a break, not a warning, and it counts in the exit status. His next step is the history-management code that leaves those summarized messages in place.